**Components of the Fysigo plugin**

The Fysigo plugin for Claude, which is 18+ only and is used to run a Fysigo coaching practice, includes two components. The first is the Fysigo connector, listed under the name Fysigo, which connects to `app.fysigo.com`. The second is named `fysigo-mcp` and is described as being for running a coaching practice through the Fysigo MCP server. Both appear under "What's included" on the plugin's marketplace listing.